**If the session owns the history in Claude Managed Agents, I guess I can't feed the agent my own reference material anymore?**

You still can. The session does store conversation history server-side, but context injection is one of the things that stay in your hands with Claude Managed Agents (beta). There are three routes for it:

- the system prompt, which is set on the agent definition
- file resources
- skills

An agent migrated from a Messages API loop can therefore receive its style guide, project notes or product background through any of these three, even though your client no longer maintains and resends the history array.